A company sells a contract-drafting assistant to law firms and runs Claude through Amazon Bedrock. Its product team wants a way for retained conversations to sit in storage under the customer's control, and it wants to offer that as part of the service it sells.

Enterprise Frontier Safeguards (EFS) fits this goal. With EFS, retained prompts and responses are kept in storage that the customer controls. The drafting company counts as a platform: a business that serves Claude to its own customers through Amazon Bedrock. The law firms are its "end customers."

A platform can offer EFS to those end customers, and the setup applies only to the models that EFS covers. The company becomes an EFS platform on Amazon Bedrock, onboards each end customer, and sends that customer's requests. Safety Cases are reviewed by whoever holds an eligible customer's S3 bucket and KMS key.